**Skills show up from one server but not from a connector**

Kenji builds mobile apps and runs Claude Code v2.1.340. His organization allows skills from MCP servers, and the skills from a server his team added work fine. A teammate mentions skills that come from a claude.ai connector, yet Kenji never sees them.

His version explains the gap. Skills from MCP servers require Claude Code v2.1.331 or later, a bar that v2.1.340 clears. For claude.ai connectors the minimum is higher, at v2.1.347 or later, so Kenji has to update before connector skills can work.

The version is only one condition. For servers other than connectors, the managed setting `disableDirectMcpSkills` turns these skills on or off for an organization. For connectors, an Owner controls them with the **Skills over MCP** switch in **Organization settings > Connectors**.